Claude's monthly recap is pictured on a phone in the Claude changelog entry titled "Monthly recap is now available on mobile." In that picture, the recap includes a headline for the month, the most active day, and the peak hour. The recap's purpose is to show how a user works with Claude each month, and it opens in the iPhone and Android apps as well as on the web.